Months ago, a setup script at a bicycle-courier company created a dispatch agent on Claude Managed Agents through an SDK call. The team now wants definitions in Git, and an engineer assumes that a file with the same name and settings will take over the running agent.

It will not. `ant apply`, the `ant` CLI command that syncs resource files (version 2.18.0 or later), tracks the resources it created in `claude-lock.json`. Anything made another way, whether in the Console, through an SDK or with `ant beta:agents create`, cannot be adopted, and applying a file that describes it creates a second resource.

The engineer has two routes. He can let `ant apply` create a new, file-managed agent and use its ID from `claude-lock.json`. Or he can keep the original, reference it by its `agent_01...` ID, and change it with `ant beta:agents update --agent-id ... --version N`.